**Q: Least privilege for the Claude Tag API: a dashboard that only displays data, and a worker that only makes changes. Which scopes go where?**

Give the dashboard's Enterprise Admin API key `read:claude_tag`, which covers every `GET` endpoint. Give the worker's key `write:claude_tag`, which covers every `POST` and `DELETE` endpoint. A key can hold one of these scopes or both, and no other scope opens the Claude Tag API (beta, Claude Enterprise organizations only).

Check one thing about the worker: `write:claude_tag` doesn't grant reads, so it can't call the `GET` endpoints. It still sees its own results, because the response to a change holds the changed resource even for a write-only key. If the worker ever needs to look something up first, add `read:claude_tag` to it.